**Q: Claude Desktop on 3P with Claude Platform on AWS: AWS bills us, so AWS terms govern the chats, right?**

Only the billing half is right. When Claude Desktop on third-party (3P) mode uses Claude Platform on AWS as its inference provider, AWS bills the usage, but conversations are sent to Anthropic and are governed by Anthropic's Commercial Terms of Service.

You may be thinking of Amazon Bedrock, which is a different provider option. With Bedrock, the app sends conversation content only to your configured inference endpoint, and Amazon Bedrock governs data handling at that endpoint. Check which of the two AWS-related options your deployment is configured with before deciding which terms to review.